**Finding out that a Claude usage report is finished**

An email tells the person who created a report that it's ready, so there's no need to wait on the page. Expect a delay of a few hours in the usual case, and more when it's a busy time. A second place to look is Analytics > Smart reports, where reports are listed under "Smart reports." This timing applies to smart reports, the Claude Enterprise feature that reports on a team's work with Claude.